**Does Heidi use Claude Code only to write code, or for review as well?**

For review as well. Anthropic's "The Claude Code guide for startups" (August 20, 2026) says that at the organizations it features, Claude Code both helps generate code and reviews it, and Heidi is its example. Dr. Thomas Kelly, Heidi's co-founder and CEO, put it this way: "We run automated code reviews against our vetted technical and compliance frameworks, flagging critical issues and routing suggested changes to the right reviewers before anything ships." By his account, the automated review checks code against frameworks Heidi has vetted, raises critical issues, and sends proposed changes to the appropriate reviewers ahead of release.